**Loading Claude API reference material into a Claude Code session**

When a project builds on the Claude API or Managed Agents, Claude Code can bring in reference material matched to the language that the project uses. The bundled skill that does this is `/claude-api`. A subcommand may follow the name. Two mention Managed Agents (`managed-agents-onboard`, `managed-agents-secure`), two are audits (`prompt-audit`, `harness-audit`), and two are optimizations (`cost-optimize`, `latency-optimize`). The remaining six are `migrate`, `upgrade`, `api-version`, `build-eval`, `hillclimb`, and `preserved-thinking-migration`.